`ThreadPoolExecutor` in Python runs the parallel tool calls from a Claude Messages API response at the same time by giving each call its own thread:

```python
with ThreadPoolExecutor() as pool:
    results = list(pool.map(run_tool, calls))
```

`calls` is the list of `tool_use` blocks from the response, and `run_tool` is a function that runs one tool call and returns its result. When each call spends most of its time waiting on another system, the waits overlap instead of adding up. This is usually safe for independent, read-only tools; tools that change data or need a set order might be better run one after another.